**The descope-byos-builder skill**

`descope-byos-builder` is a skill in the Descope plugin for Claude, used when building React "Bring Your Own Screen" (BYOS) custom UI on top of a Descope flow. It reads the flow JSON in one of two ways. When the Descope MCP (Model Context Protocol) Server is connected, the JSON comes through that server; otherwise the skill works from Console exports.